Mei, a sales engineer, opens her laptop at a branch office and finds that her company's quoting plugin no longer loads. IT moved the plugin catalog to a new server yesterday, and the branch network can't reach it yet.

This is how Claude Desktop on 3P behaves during a plugin marketplace move, where an administrator points the `marketplace.json` catalog's entry at a new source and sets `expectedName` to keep users' plugins. If a device can't fetch the new source, or rejects it, the plugins from that marketplace stop loading on that device. The **Plugins** page shows the reason in a banner, which Mei can pass on to IT.

The plugins load again once her device fetches the new source. There is one exception: she may have to reinstall a plugin that a Claude Desktop version before 1.44121.0 installed.